A `max_tokens: 0` request refreshes the Claude API's 5-minute prompt cache. Anthropic tested it three times each on Claude Fable 5.1, Claude Opus 5.5, Claude Sonnet 5.5, and Claude Haiku 5.5, using a 10,000-token system prompt. Sent 4 minutes after the cache write, it returned no output, read the whole entry, and wrote nothing. A further request 8 minutes after the write still read the whole entry. Without the refresh, that 8-minute request read nothing and wrote the prefix again, all 12 times.